An architecture firm is moving from a claude.ai workspace to Claude Desktop on third-party (3P), which runs on the firm's own inference provider. Rafael, the IT administrator, hears the same complaint from several staff: the reference documents they uploaded to projects and the drawings they attached to chats are missing from the history they copied over. He wants to know which export actually contains those files.

Only one does. An organization-level export is the only claude.ai export that includes the contents of project knowledge files and conversation attachments, and only a workspace owner can request it. A member's own export never holds those contents, whether the member signs in from the import wizard or chooses a downloaded file, because of a security policy on claude.ai.

Rafael isn't a workspace owner, so he asks the partner who holds that role to request the organization-level export.